Shorter seemed better to the engineer of a patent-drafting assistant, who sent `{"type": "policy"}` for every qualifying law firm and got a `400` back. On Claude Platform, a company marks an end customer as eligible for zero data retention (ZDR) by setting `efs_edc_20261119` in the `policy_attestations` of the customer's user profile, under the `platform-efs-attestation-2026-11-05` beta. The value records how the customer qualified:

* **Matched against Anthropic's eligibility list:** `{"type": "list", "eligibility_list_id": "elst_..."}`, with the ID of the list version used for the match.
* **Met criteria that Anthropic approved in writing:** `{"type": "policy"}`.

The `policy` value returns a `400` error when the organization has to name a list version. These firms were found on the list, so the engineer should send the `list` form with the recorded `elst_` ID.